**I'm new to this. My Claude Agent SDK agent uses the built-in tools on files on my laptop. Do those tools exist in Claude Managed Agents, and which files do they see?**

They do, but they operate somewhere else. Under the Claude Agent SDK, built-in tools execute in your process and touch your filesystem. In Claude Managed Agents (beta, header `managed-agents-2026-04-01`), you add the agent toolset entry to the agent's `tools`, and those same tools run inside the session sandbox, working against `/workspace`. In Python:

```python
agent = client.beta.agents.create(
    name="Task Runner",
    model="claude-opus-5-6",
    tools=[{"type": "agent_toolset_20260401"}],
)
```

The sandbox is where a session handles code execution, file operations and bash. To let the agent read files from your laptop, upload or mount them as session resources.